**A wildcard shortcut that stops working**

To avoid prompts, Raj long ago allowed `Bash(python*)` in Claude Code. After he enters auto mode, where a classifier model reviews actions instead of him, that rule no longer applies. On entering auto mode, Claude Code drops broad allow rules that grant arbitrary code execution, including:

- Blanket `Bash(*)` or `PowerShell(*)`
- Wildcarded interpreters like `Bash(python*)`
- A wrapper followed only by a wildcard, like `Bash(timeout *)`
- Shell rules that start with a wildcard, like `Bash(* --version)`
- Some wildcarded paths, like `Bash($HOME/bin/*)`
- Package-manager run commands
- `Agent` and `Monitor` allow rules

Narrow rules like `Bash(npm test)` stay in effect, so Raj can pre-approve specific commands that way. He doesn't need to recreate anything, because Claude Code restores the dropped rules when he leaves auto mode.